The `claude_artifact_published` activity, returned by the Compliance API's GET `/v1/compliance/activities` endpoint on the Claude API, records that a new version of an artifact was published. What it means depends on where the artifact originated. For an artifact created in a chat, this activity marks the action that made the artifact publicly viewable. Artifacts created outside a chat log the same activity type when they are saved, including private ones.